**Comparing the two starting points for a move to Claude Models on Google Cloud (Anthropic managed)**

Claude Models on Google Cloud (Anthropic managed) is the Claude API operated by Anthropic and reached through a Google Cloud project. The work of adopting it depends on where the code runs now.

**Starting from an existing Anthropic organization.** The main task is rebuilding. Neither API keys, workspaces nor Claude Console settings transfer, so workspaces are recreated and callers receive IAM roles on the project rather than API keys. Stored resources remain where they are: files, skills, batches and Claude Managed Agents resources. The two organizations are independent and can run in parallel, which allows a gradual move while the older one keeps its current billing.

**Starting from Claude Models on Google Cloud (Google managed).** The main task is changing the client, in this order:

1. Complete account setup.
2. Grant `roles/claude.user` to each identity that makes calls, and set the project and workspace ID as environment variables.
3. Install the SDK package that provides the new client.
4. Replace the import and the client.
5. Check model IDs, features and location.
6. Run a test request, then your own code.

Location matters if the code uses a multi-region or regional endpoint today. In that case, find out which location the Anthropic managed offering uses.

**Shared by both paths.** Each feature the code relies on should be checked against the new offering's feature support, and its rate limits reviewed before production traffic moves. Workloads that depend on a zero data retention (ZDR) arrangement need a look at the data retention terms first.